A code review of a PHP request handler that uses Claude Managed Agents should flag any line that builds a new agent on each incoming request. Since an agent persists and is referenced by ID, the handler should start a session from an ID that was stored earlier. Some projects must provision agents and environments programmatically, and the PHP SDK supports that, but even then the creation step runs during setup. The call to move out of the handler is `agents->create`, reached as `$client->beta->agents->create()`.